A game designer is building a project on Sui and wants Claude to check live data while she tests. She has seen long tool lists for other networks and asks what is actually listed for hers, so that she can plan around it.

Sui is one of six protocols supported by BlockchainQuery, a Claude marketplace plugin provided free by the Pocket Network Foundation. Its tool list shows two Sui tools:

```
sui_get_balance
sui_get_object
```

One is named for balances and the other for objects. This is a smaller set than the nine tools listed for EVM, the six for Cosmos or the five for Solana, and `sui_get_object` is the only listed tool with "object" in its name. After adding BlockchainQuery to Claude, she can count on those two names for Sui lookups, without API keys or authentication.